**Q: Could someone show a whole Python request that has Claude classify one line of feedback against a schema? I'm unsure which method to call and where the schema goes.**

Call `client.messages.parse()` and give the Pydantic class to the `output_format` parameter. This is how the Claude Python SDK makes a structured outputs request, meaning one whose response follows a schema you send:

```python
from pydantic import BaseModel

client = Anthropic()


class Classification(BaseModel):
    category: str
    confidence: float
    tags: list[str]
    sentiment: str


feedback_text = "Great product, but the delivery was slow."
response = client.messages.parse(
    model="claude-opus-5-6",
    max_tokens=1024,
    output_format=Classification,
    messages=[{"role": "user", "content": f"Classify this feedback: {feedback_text}"}],
)
```

The class itself, `Classification`, is the value of `output_format`. The text to classify goes in the user message, while `model` selects `claude-opus-5-6` and `max_tokens` is set to 1024.